**The connection test and a corporate launcher**

The connection test in Claude Desktop on 3P uses the credential in Claude Desktop's configuration and doesn't go through a corporate launcher, the organization's program for starting Claude Code. The Claude tab and session titles behave the same way. A passing connection test therefore says nothing about whether the launcher supplies a credential. The check that works is to start a Code session and send a message. With no credential, the session starts, and each reply fails with a message that Claude Code has no working credentials.